Explore and Plan are built-in subagents in Claude Code, and both skip `CLAUDE.md` at startup. An instruction that lives only in `CLAUDE.md`, such as a project convention or a build command, is therefore not loaded when either agent starts. When you hand work to Explore or Plan and it depends on such an instruction, restate the instruction in your delegating prompt.